Hundreds of throwaway test conversations have come out of a week spent tuning a board-game rules assistant. Its developer assumes they vanish once each run ends and has written no cleanup step.

That assumption is wrong for Claude Managed Agents (beta). A session is a stateful resource, so its transcript persists until you delete it. To get rid of the test runs, the developer has to delete them, and a cleanup step belongs in the testing routine.

The product's standing on zero data retention (ZDR) is worth knowing too. Claude Managed Agents is not eligible for ZDR. The one exception is self-hosted Managed Agents under Legacy ZDR. Self-hosted Managed Agents means running the whole service on your own infrastructure, which is a different arrangement from a self-hosted sandbox, where only the tools run on your machines.